Four people at a drone-photography marketplace ask for four different views of the same Claude API usage. The project manager wants spending tied to Jira work. One engineer wants to query the data through OpenTelemetry. Another wants dashboards without installing an agent. A third wants tracing that happens automatically.

Each request matches a partner integration for Claude API usage and cost, ready to use without custom code. Tempo suits the project manager, since it attributes usage and cost to Jira work items. Honeycomb gives advanced querying and visualization through OpenTelemetry. Grafana Cloud is the agentless option, with out-of-the-box dashboards and alerts for LLM observability. Datadog provides LLM Observability with automatic tracing and monitoring. CloudZero, Harness and Vantage also offer integrations.